**Does "Building with the Claude API" test you at all, and do you get anything for finishing?**

It does both. The Claude Academy course "Building with the Claude API" contains 8 quizzes in total, and a completion badge comes at the end. Seven of the quizzes close out a module: accessing Claude with the API, prompt evaluation, prompt engineering techniques, tool use with Claude, features of Claude, Model Context Protocol, and agents and workflows. The eighth is the Final Assessment. As an example of length, the quiz on tool use with Claude is number 4 of 8 and is listed at 5 minutes. The RAG and Agentic Search module and the Anthropic apps module list no quiz of their own.